To see Anthropic using your customer-managed encryption key (CMEK), look on the cloud provider's side. Calls to the key show up after it has been attached to a Claude Platform workspace and has taken effect. The place to find them is the provider's audit log, which with Google Cloud KMS requires enabling Data Access audit logs for Data Read and Data Write.